At a national agency that needs sovereign infrastructure for cyber defense, a program officer has two questions about hosting Claude on site. Who will be running the equipment, and will it work with what the agency has already set up?

In Claude via AWS AI Factories, AWS deploys and operates the AI infrastructure inside the customer's data center. The customer has a say over the people involved: the customer and AWS jointly agree on operator nationality and security clearance. Neither side sets those terms alone, so the officer can expect to settle them together with AWS. As for existing systems, once the AI Factory (the dedicated deployment at the customer's site) is live, it connects to the AWS services, tools, and data pipelines the customer already uses.